**How to export a cost basis report with the tres-cost-basis skill**

The tres-cost-basis skill belongs to the TRES Finance plugin for Claude Code and works through the TRES Finance MCP connector's GraphQL API. It exports a report in three steps.

**1. Find out which exports exist.** Run the `availableReportTypes` query:

```graphql
query AvailableReports {
  availableReportTypes {
    name
    exportType
    entitiesType
    llmDescription
  }
}
```

The skill names these types among the ones related to cost basis:

- `COST_BASIS_STACK_PER_ACCOUNT`: inventory lots grouped by wallet
- `COST_BASIS_STACK_PER_ASSET`: inventory lots grouped by asset
- `COST_BASIS_INVENTORY`: full inventory detail
- `COST_BASIS_ROLL_FORWARD`: period-over-period roll forward
- `REEVALUATION`: reevaluation records

**2. Trigger the export.** The `organizationBalance` query starts it when given `exportName`, `exportFormat`, `currency` and `outputFormat`. The chosen report type goes in `exportFormat`:

```json
{
  "exportName": "Cost Basis Stack Per Asset - April 2024",
  "exportFormat": "COST_BASIS_STACK_PER_ASSET",
  "currency": "usd",
  "outputFormat": "XLSX"
}
```

**3. Wait for the file.** Poll the `report` query, which is ordered by `"-created_at"`:

```graphql
query Reports($limit: Int, $offset: Int) {
  report(limit: $limit, offset: $offset, ordering: "-created_at") {
    totalCount
    results {
      id
      name
      status
      downloadUrl
      createdAt
    }
  }
}
```

The skill instructs Claude to repeat this roughly every 10 seconds and to give the user the `downloadUrl` only once `status` reads `"DONE"`. It marks this as critical: during `IN_PROGRESS` the file has not yet been written to S3, so opening the link produces a NoSuchKey error.